`MessageAccumulator.message()` in the Claude Java SDK returns the final `Message` assembled from streaming events, and it has one precondition: the stream must have been read to its end. If it was not, the method throws. Call it after the code that consumes all of the events, as shown here.

```java
MessageAccumulator accumulator = MessageAccumulator.create();
try (StreamResponse<RawMessageStreamEvent> streamResponse = client.messages().createStreaming(params)) {
    streamResponse.stream().forEach(accumulator::accumulate);
}
Message message = accumulator.message(); // throws unless the stream was read to its end
```